`pulse_compute.py`, the morning-plant-pulse compute engine in Anthropic's Claude for Manufacturing plugin, treats two kinds of stop as open even though they carry an end time. Last night's final stop counts as open when its end time can be read and it ran an hour or more on one machine alone; the reason is that some systems close every stop at the end of a shift. A stop whose end lies more than a year ahead also counts as open, even when several machines share it.